**Q: What does `processed_at` mean on Claude Managed Agents events? Is it the time I sent the event?**

It isn't the send time. `processed_at` is an ISO 8601 timestamp set when the event finishes processing, and events on the session stream carry it. The exception to plan for is timing: a client-sent event such as `user.message` has `processed_at` set to `null` while it waits behind earlier events, and gets its timestamp once the agent processes it. That makes the field useful for telling a queued event from a processed one, both on the live stream and in the history returned by `events.list()`.